# How to see who worked in a particular project

Suppose a team lead wants per-user daily activity for one project. The user activity data in the Claude Enterprise Analytics API can be filtered by project, subject to the limits in these steps.

**1. Identify the kind of project.** A classic project is a bundle of chats and is reported by `/v1/organizations/analytics/apps/chat/projects`. A project in the new projects experience is a single ongoing conversation where Claude coordinates related work and opens a thread for each task. It is reported by `/v1/organizations/analytics/projects`. The two endpoints share no project IDs, so listing every project in the organization takes a call to each.

**2. Check that the filter applies.** The project filter on user activity works with classic project IDs only, and passing an ID that begins with `chan_` produces a 400 error. For a `chan_` project, use the `project_id` filter on `/v1/organizations/analytics/projects`. That filter accepts nothing but `chan_` IDs, and the endpoint's query parameters match those of the classic project usage endpoint.

**3. Read both possible locations.** In filtered results, a user's project activity for a day sits in one place only. It is all in `chat_cowork_unified_metrics.chat` when the user sent a chat message that day in Chat and Cowork unified (claude.ai chat with Cowork's features built in). On any other day it is in `chat_metrics`. A report that reads only `chat_metrics` misses the first group of days.

**4. Leave the skills column blank.** With the project filter on, `distinct_skills_used_count` in `chat_metrics` comes back as `null`. A `null` field inside a per-product metric object means the value is unavailable. It does not mean that the user used zero skills.